# Pre-launch checklist for Messages API async tools

Run through these checks before shipping an agent that uses async tools, the Claude Messages API feature in which a slow tool call is answered right away and its real result is sent later.

**1. The model is supported.** The feature is stable on these models:

- `claude-fable-5-2`, `claude-fable-5-1`, `claude-fable-5`
- `claude-mythos-5-2`, `claude-mythos-5-1`, `claude-mythos-5`
- `claude-opus-5-6`, `claude-opus-5-5`, `claude-opus-5`, `claude-opus-4-8`
- `claude-sonnet-5-6`, `claude-sonnet-5-5`, `claude-sonnet-5`
- `claude-haiku-5-5`

**2. The platform offers the feature for that model.** Async tools are stable on the Claude API, Amazon Bedrock, Claude Platform on AWS, Microsoft Foundry, and Claude Models on Google Cloud in both its Anthropic managed and Google managed forms. The set of models differs by platform. Claude Platform on AWS, for example, lists none of the Mythos models for this feature.

**3. Bedrock requests use the right operation.** On Amazon Bedrock (bedrock-runtime), async tools work through InvokeModel only, not Converse, and they aren't available in AWS GovCloud.

**4. The retention behavior is understood.** Async tools are eligible for zero data retention (ZDR), with restrictions for Covered Models. Used without a message thread, they store nothing of their own. A message thread isn't ZDR eligible, and its retention covers the entire conversation, including calls that are still running.

**5. Tool output has been reviewed for safety.** List the tools that return text from outside your control, and mark those that take a risky step. Safe handling of async output matters most for tools such as a deploy or a payment, and it belongs in the plan before the build starts.